**Two silent adjustments compared: clamping to 100% and filling with 1.0**

The daily-production-report skill in Anthropic's Claude for Manufacturing plugin forbids two ways of tidying an OEE calculation, where OEE is availability multiplied by performance and quality. One changes a measured value, and the other invents an unmeasured one.

| | Clamping availability | Substituting 1.0 |
|---|---|---|
| When it tempts | Unscheduled overtime pushes run time above planned production time | A component cannot be computed |
| Example | Availability of 118% capped at 100% | 0.78 × unknown performance as 1.0 × 0.96 gives 75% |
| What gets hidden | The overtime and the problem with the schedule definition | The fact that nobody measured the value |
| What Claude is told to do | Report the figure as a finding about the schedule definition | Report the available components and say the composite is unavailable |

The second example concerns a hypothetical plant without routing standards, which leaves its performance unknown. A real performance of 0.71 would have brought that plant's OEE to 53%, so the substitution errs in the flattering direction. The skill ranks the ban on substitution as the rule that matters most. It extends the plugin's shared `absent-is-not-zero.md` guidance to the most-watched number in the plant and sums it up as "Absent is not zero, and absent is also not one hundred percent."

Readers of a production report are well placed to notice a distorted result. According to the skill's OEE reference, people in operations know the number by heart: 60–70% is normal for a plant and 85% is world-class. A wrong OEE therefore destroys trust in the whole report, and the reference's example is a supervisor who stops reading after seeing 91% on a bad week.